**Matching a Zoom workload to a bot type by purpose and cost**

Passive transcription and analytics fit the lighter of the two bot designs compared in the Meeting SDK Bot (Linux) guide of the partner-built Zoom plugin: the RTMS bot, a read-only service that uses WebSocket only and so consumes fewer resources. Moderation, recording and interactive behavior fit the heavier design, which carries the full SDK. That design is the Meeting SDK bot, a visible participant in the meeting.